**TODO(workshop-7): answering `agent.custom_tool_use`**

TODO(workshop-7), in `src/lib/orchestrator.ts`, is the last stub of the research-desk workshop in Anthropic's cwc-workshops repository and belongs to Act 5. When the head of research's event stream delivers `agent.custom_tool_use` for the `dispatch_analysts` tool, the handler runs the analysts and sends the compiled scorecards back as a `user.custom_tool_result`, matched by the id of the tool-use event. Until the server sends that result, the head's session stays idle at `requires_action`, with the Claude Managed Agents platform waiting on the server's code.